# Questions on how far to trust `reach` and `updated_at`

Two fields of the `BetaPlugin` object in Anthropic's Plugins API are easy to over-read. The `reach` field classifies the version that claude.ai serves to members, and `updated_at` is an RFC 3339 timestamp. The API is for Claude Enterprise organizations, and it excludes Claude Platform (Claude Console) organizations and those with HIPAA readiness enabled.

**An old Plugin version says `contained`. Would the same files get that value now?**
Not necessarily. The value is normally fixed at storage time under the rules of that time. Stored today, those files could be `privileged`, `remote` or `null`.

**Can an old value be too strict?**
It can. A version marked `privileged` earlier might be `contained` under today's rules, though it might equally be `remote`. Older versions can also be `null`.

**A skill file was past a size limit. What will `reach` show?**
If that file could change the value, `contained` is excluded. Expect `null` or `privileged`, or `remote` when another declaration makes the version `remote`. The same holds for commands and other Markdown files, and for frontmatter or text that could not be read.

**An administrator changed installation settings. Why is `updated_at` the same?**
Neither installation settings nor shares affect that timestamp. It responds to a change of served version and, normally, to a new version.

**The Plugin was pinned to the version it already served, yet the timestamp moved. Is that a bug?**
No. Pinning an unpinned Plugin counts as a served-version change even when the version stays the same.

**Someone saved a version in claude.ai and `updated_at` stayed still. Was the version lost?**
An unchanged timestamp does not show that. When such a version waits for its content scan, storage does not necessarily move `updated_at`; becoming the served version does.